**Am I right that the editorial brief skill in Facebook Posts Skills - Automations.app narrows a post down to a single outcome for the reader?**

You are. The facebook-post-editorial-brief skill starts from a business goal and turns it into a focused brief for an organic Facebook Page post. That brief has one reader outcome, along with measurable evidence. The skill ships in Facebook Posts Skills - Automations.app, a plugin listed in the Claude marketplace with 12 Agent Skills for organic Page posts. Its stated limits are the same as those of its sibling skills for captions and calendars: it is for organic Page posts only, and it does not cover Ads, Reels or publishing.